**Questions and answers: the files in a Binder Gauntlet working folder**

Binder Gauntlet is Anthropic's Claude Code skill for designing and checking de novo miniprotein binders. These answers follow Route A, a GPU machine the user controls.

*What goes in the folder?* It sits outside the repository and holds `TOOLS.md` (how to call each tool), `target/` and `controls/`. A setup-check prompt asks Claude to report missing files, run `nvidia-smi` and each tool's smoke test singly, and tabulate OK or failed. This takes 10 to 20 minutes the first time, mostly fixing `TOOLS.md`, and the guide says to wait until every tool has responded.

*What is the reference panel in `controls/`?* The guide recommends publicly sourced FASTA sequences. The natural partner or a known binder, cut from a deposited complex, is a positive. A shuffled positive, one or two unrelated well-folded proteins of similar size, and one or two format-matched binders of other targets are negatives. The closest human paralogue and the mouse or cynomolgus orthologue are optional, for specificity and cross-reactivity checks.

*How are the final designs chosen?* The design brief, the guide's main prompt, asks Claude to apply the skill's cheap checks at every selection round so that they steer what is kept, dropped or redesigned, and to list what was set aside and why. About thirty survivors are picked across as many backbone-shape clusters as the scores allow, none closely copying the target, structures or controls.

*What is written?* The brief asks for `designs.csv` (one row per design), a model file per design under `models/`, `report.md`, `dossier.md` with its per-design CSV, and scripts and logs under `jobs/`. Candidates are batched so that each tool run loads a model once.

*What if the session stops?* The brief asks for early complete versions of `designs.csv`, `models/` and `report.md`, leaving a usable panel.